**Choosing which agent version a deployment uses**

To deploy a particular version of an agent in the Claude API's beta Managed Agents, pass an object containing both the agent's id and its version. To take the most recent version instead, pass only the ID string, and the latest version gets pinned. Both choices are made through the `agent` body parameter of Create Deployment, `POST /v1/deployments`. Archived agents are not eligible, and neither is an ID for an agent that does not exist.